catalog-design is a skill in the Xsolla AI Toolkit, a plugin in the Claude marketplace on claude.com. According to its description, it configures the Xsolla catalog for a game and wires the full sell-side flow. What it covers includes virtual items, virtual currency and its packages, bundles, game key packages, item groups and regional pricing.